**We'd like to pull Claude's access to a vendor API for a week and bring it back afterward. Can I delete the Bundle credential and restore it later?**

You can't restore it. Deleting a Claude Tag Bundle credential can't be undone, so bringing the access back means adding the credential again, and that requires your own copy of the secret.

Confirm that you have that copy before you delete. The Claude Tag API (beta, Claude Enterprise organizations only) never returns the secret in a response, so reading the credential beforehand won't give it to you. Adding the credential again also takes a name and the service's hosts, so note those down first. After the delete, the access that the credential gave Claude ends within about a minute.